Who approves or supervises contract work varies by workplace, so setup for the Commercial Counsel plugin asks each kind of legal team something different. A clinic or legal aid office hears questions on who supervises and when a matter reaches the supervising attorney; a government lawyer, on the agency's or office's internal approval chain. An in-house team describes its escalation matrix, names its GC/CLO (general counsel or chief legal officer) and says when issues go to the business. A midsize or large firm covers approval chain, billing thresholds and sign-off above the user. Anthropic's `cold-start-interview` skill for `commercial-legal` in anthropics/claude-for-legal sets these branches.